Rosa is writing a local MCP (Model Context Protocol) server that searches her firm's parts catalog. Her log file mixes requests from many conversations, and she had considered a wrapper script that invents an identifier at each launch. She also wants the server to know when Claude Code started it.

Claude Code 2.1.154, released May 28, 2026, began passing two environment variables to stdio MCP server subprocesses: `CLAUDE_CODE_SESSION_ID` and `CLAUDECODE=1`. A launch script can read both:

```bash
if [ "$CLAUDECODE" = "1" ]; then
  echo "session: $CLAUDE_CODE_SESSION_ID" >> server.log
fi
```

The change was stated for stdio servers, which run as subprocesses. Version 2.1.163 (June 4, 2026) followed up: on `--resume`, stdio MCP servers began receiving the same `CLAUDE_CODE_SESSION_ID` as hooks and Bash.